**Review of a proposed seat change on a Claude Team plan**

*The proposal:* "Eight of our ten Premium members should move to Standard seats. I'll change each person's Tier dropdown in Organization settings > Members today. Next week we'll add seats for new hires, and several invitations are still out."

**Comment 1: use one submission.** The per-member Tier dropdown should not be used to move several members from Premium to Standard. Open Organization and access, click "Manage" under Total seats, choose "Add or change seats," and enter the Premium and Standard totals together.

**Comment 2: nobody has to be moved first.** The Premium total can be set to 2 while ten members still hold Premium seats. The members beyond the new total are moved onto Standard seats automatically at renewal. One limit applies to the other number: the Standard total cannot be lower than the organization's current billable members.

**Comment 3: the order is risky.** A Team plan keeps only one scheduled seat change pending at a time. Three events replace the pending change: submitting a new one, adding seats, and accepting a new invite. Adding seats next week would replace today's downgrade, and so would an accepted invitation. Buy the seats and settle the invitations first, then submit the downgrade.

**Comment 4: clear stale invitations.** Pending invitations count toward the seat limit. If "Add member" is unavailable for the new hires even though seats show as available, revoke the invitations that won't be accepted or purchase more seats. Purchasing is limited to Owners and Primary Owners.